**Q: I add `--init` to every `docker run` out of habit, so leftover child processes get cleaned up. I need it for the MCP Inspector image too, since it launches servers with `npx`, right?**

No, the MCP Inspector image (`ghcr.io/modelcontextprotocol/inspector`) already handles this. Its entrypoint is `tini`, which does two jobs: it reaps the processes that `npx`-launched stdio servers leave behind, and it forwards signals. A stdio server is an MCP server that the Inspector spawns as a process. Because `tini` is in place, `docker run --init` is unnecessary and the plain command is enough:

```bash
docker run --rm -p 127.0.0.1:6274:6274 ghcr.io/modelcontextprotocol/inspector
```

One exception applies: add `--init` if you override the image's entrypoint, because `tini` is then no longer what starts the container.